**Running Zoom RTMS with Video SDK sessions**

To use Zoom RTMS with Video SDK sessions, a developer copies two values from the Video SDK app credentials in Zoom Marketplace. The Zoom plugin for Claude, a partner-built plugin in the anthropics/knowledge-work-plugins repository, says in its RTMS reference that both are required in Video SDK RTMS mode. The value used for RTMS with those sessions goes in `ZOOM_VIDEO_SDK_KEY`, and the one that handles session authentication and signing goes in `ZOOM_VIDEO_SDK_SECRET`.